**Support desk entry: "I tried to link, and your product still says I'm not linked"**

Applies to apps using linked billing in Claude Platform OAuth (beta). A connection is the record that ties the customer's Claude organization to one of our user profiles. Find how far the attempt got.

**No callback reached our redirect URI.** The customer closed the approval page, or the `request_uri` from our pushed authorization request had expired or been used already. We can't distinguish these. A `request_uri` lives 10 minutes from creation and is single-use; when it is stale or spent, the approval page displays an error and doesn't return the browser to us. Start over with a new pushed authorization request and have the customer approve again.

**The callback came, but the code exchange returned `unauthorized_client`.** No connection was made. Check our app in the Claude Console:

- An `error_description` of `the client is not registered for this grant` points to a missing operator service account.
- If it names a workspace problem, the app lacks a default workspace that isn't archived, or the operator service account isn't a member of it. Pick a workspace the account belongs to, for example the built-in **Default**.

**Billed requests return 403 `user_profile_billing_not_authorized`.** If the request's profile and credential are right, read the connection status for this app:

- `not_connected`: the customer hasn't linked through this app. A link made only through another of our apps, such as a separate test app, doesn't count here.
- `disconnected`: the connection has ended. The profile shows as **Unlinked** on the User profiles page, and `last_revoked_reason.type` gives the reason.

With either status, requests can bill only us, with `bill_to: "self"`, until the customer links.